Earnings transcripts, estimates, index data and company fundamentals can be reached from the same provider that supplies news and global macro data. That provider also carries real-time stock prices, historical stock prices and corporate actions, together with dividends, stock splits and initial public offerings (IPOs). All of these data types are offered by viaNexus, the financial data marketplace whose Claude marketplace listing is viaNexus vAST.